**Keeping the MCP Registry publishing tool on a fixed release**

A GitHub Actions job that publishes an MCP server to the preview-stage MCP Registry should download a known release of `mcp-publisher` instead of whatever the `releases/latest` URL currently points to, because that URL is mutable. Upgrades are meant to be a deliberate edit that names the wanted release tag. The example workflows hold that tag, `v1.8.1`, in the job's `env` block under the name `MCP_PUBLISHER_VERSION`, and build the download URL from it:

```bash
base_url="https://github.com/modelcontextprotocol/registry/releases/download/${MCP_PUBLISHER_VERSION}"
```